A developmental biologist wants to explore a very large cell atlas on his laptop, but loading and working with the full file exhausts the computer's main memory.

The scvi-tools troubleshooting guide in Anthropic's bio-research plugin covers memory errors caused by a dataset too large for system RAM, and it offers three measures. For initial exploration, subsample the cells; its example draws 50,000 at random without replacement. Open the file in AnnData's backed mode with `backed='r'`. Reduce the gene count aggressively by keeping only the highly variable genes.

```python
adata_sample = adata[np.random.choice(adata.n_obs, 50000, replace=False)].copy()

adata = sc.read_h5ad("large_data.h5ad", backed='r')

adata = adata[:, adata.var['highly_variable']].copy()
```

The last line reads the `highly_variable` column of `adata.var`, so those genes must already be marked. The subsample is meant for his first look at the data.